**Adding system guidance partway through a Claude Managed Agents session**

Seven models accepted mid-conversation system messages, per the docs when Anthropic's launch-your-agent inventory was refreshed on 2026-09-21: Claude Opus 4.8, Opus 5, Opus 5.5, Fable 5, Fable 5.1, Mythos 5 and Mythos 5.1. On those, a client can extend a session's system context with between 1 and 1000 text items, although the agent's own `system` field does not change. Any other primary model rejects the attempt. If the session is paused on `requires_action`, the guidance must follow a tool result within the same request. The Claude Managed Agents event for this is `system.message`.